Java code that plans to detach a file from a Managed Agents session later should keep the return value of the attach call, because the upload's ID is not the one used for removal. In the Anthropic Java SDK, `file.id()` from `client.beta().files().upload(...)` goes in when attaching. The beta method `client.beta().sessions().resources().add(...)` then returns a resource with an ID of its own, of the form `"sesrsc_01ABC..."`. That value, read as `resource.id()`, is the one to pass to `client.beta().sessions().resources().delete(...)`.